An interior-design mood board tool must reconnect its studio customers because its billing identity was archived. The account manager suggests disconnecting everyone tonight and emailing whichever designer uses the product most.

That plan can leave studios disconnected. With Linked billing, the Claude API beta where customers pay through their own Claude organization, archiving the operator service account means every customer is unlinked in the Claude Console and links again. Only a person with the Admin or Billing role at the customer can do that linking. The team should agree on a time with that person before unlinking starts.

Once the app has a new operator and the back end authenticates as it, each studio links again with its existing user profile. The back end then stores the new connection ID and OAuth tokens in place of the earlier ones.